**Q: After I approve someone's request for a bigger limit, do I have to make a second call to see which limit was created?**

No. In the Claude Enterprise Admin API (public beta, for Enterprise organizations with usage credits enabled), the response to `POST /v1/organizations/spend_limit_increase_requests/{spend_limit_increase_request_id}/approve` already includes it. You get back the `spend_limit_increase_request` object with `status: "approved"`, plus an extra `spend_limit` field holding the per-user SpendLimit that the approval wrote:

```json
"spend_limit": {
  "type": "spend_limit",
  "id": "spl_01RsTuVwXyZaBcDeFgHiJk",
  "created_at": "2026-05-11T10:05:02Z",
  "updated_at": "2026-05-11T10:05:02Z",
  "scope": { "type": "user", "user_id": "user_01AbCdEfGh" },
  "amount": "75000",
  "currency": "USD",
  "period": "monthly"
}
```

That nested object gives you the `spl_` ID, the `scope` of type `user` naming the member, the `amount` in minor units, the `currency` and the `period`.